**`onFailure` / `on_failure` on a hook matcher**

`onFailure` is a hook matcher option in the Claude Agent SDK that decides what a failed callback does. Setting `onFailure: "block"` in TypeScript, or `on_failure="block"` in Python, blocks the action when the callback fails, where otherwise it would proceed on most events. You need TypeScript Agent SDK v0.3.317 or later, or Python Agent SDK v0.2.177 or later. Six events don't always block with it set: `Stop`, `SubagentStop`, `TaskCompleted`, `TeammateIdle`, `PermissionRequest` and `PostToolUse`.

```python
HookMatcher(matcher="Bash", hooks=[check_policy], on_failure="block")
```

Here `check_policy` stands for your own callback.